**My code runs one shell command, returns the output, and prints Claude's next reply as the final answer. Sometimes that reply is another command instead. Bug?**

No, that is how the bash tool (`bash_20250124`) works on the Claude API with any model that accepts it, such as `claude-opus-5-6`. Once Claude receives a `tool_result`, it can go either of two ways: request a further command in the same session, or finish its answer. Your application therefore needs a loop instead of a fixed second request.

Check `stop_reason` on every response. While its value is `tool_use`, run the requested command in your existing bash session, send the output back as a `tool_result` in a `user` message, and check again. Leave the cycle once `stop_reason` is no longer `tool_use`.